"Do not supplement silently" is a rule in `fto-triage`, the freedom-to-operate triage skill in Anthropic's ip-legal plugin. It tells Claude to attribute a patent to the search when a search surfaced it, and to say so when the user mentioned it. Claude is never to invent a patent number, fill in a claim element the file doesn't support, or imagine an expiration date. Where maintenance fee status is unavailable, Claude writes: "maintenance fee status not verified from search result — confirm in PAIR before relying on in-force status."